Salesforce stage names drift over time, for example from "7 - Closed Won" to "Closed Won", so recent records alone can miss variants. One way to surface them all is to narrow to the intended opportunity type (renewals dominate most workspaces), read up to 50 opportunities from the last 6 months, exclude known stages with `stringListFilter none [stages seen so far]` until the result is empty, and repeat once on an older window. Counting each candidate through `stringListFilter any [value]`, `["recordCount"]`, `limit` 1 and `total` confirms it. That procedure belongs to the Common Room plugin's roi-attribution skill.